**Annotated listing: what a short multiagent program sets in motion**

The Python SDK program below targets Claude Managed Agents, which is in beta. It assumes an existing `research_agent`, `environment` and `vault`. The `multiagent_20261001` type is not available on Amazon Bedrock.

```python
lead_agent = client.beta.agents.create(
    name="lead",
    model="claude-opus-5-6",                                    # A
    tools=[{"type": "agent_toolset_20260401"}],                 # B
    multiagent={
        "type": "multiagent_20261001",
        "subagents": {
            "type": "enabled",
            "predefined_agents": [
                {"type": "agent", "id": research_agent.id},     # C
            ],
        },
    },
)

session = client.beta.sessions.create(
    agent=lead_agent.id,                                        # D
    environment_id=environment.id,
    vault_ids=[vault.id],                                       # E
)
```

**A.** This model is the lead's. The researcher is a predefined agent, saved earlier with its own configuration, and can run something else, such as `claude-haiku-5-5`.

**B.** These tools serve more than the lead. An inline agent, which is defined when work is handed out and never saved, uses the tools and MCP servers of the agent that the session runs. With no definition of its own, it can't be restricted by declaring fewer servers. Permitting only listed agents means disabling `inline_agents` under both `subagents` and `workflows` and listing at least one agent in each.

**C.** One entry does not mean one worker. The lead can call multiple copies of the researcher, up to the session's thread limit. The list accepts as many as 20 unique agents, and `workflows.predefined_agents` has a separate allowance of 20.

**D.** Only the lead is named. It delegates as needed to its listed subagents and, because this program leaves the default in place, to inline agents.

**E.** Include `vault_ids` when MCP servers need credentials.